Which Claude Platform request suits a developer who has no particular skill ID in hand and wants to look over skills as a group? A `GET` on the Skills API base path, `/v1/skills`, with nothing after it. Of the four `GET` operations in that API, it is the only one whose path needs no skill ID. The operation is called List Skills, written in full as `GET /v1/skills`.